**Writing a converter for hillclimb transcripts. Is `"tool"` an accepted role?**

It is not one of the listed values. The `Turn` type in the hillclimb state schema (v2), which represents one entry of a transcript, defines five roles and splits tool activity into a call and a result:

```ts
{
  role: "system" | "user" | "assistant" | "tool_call" | "tool_result",
  content:  string,
  name?:    string,
  thinking?: string,
  attachments?: Attachment[],
}
```

Map your tool invocations to `"tool_call"` and their outputs to `"tool_result"`. Besides `role` and `content`, a turn has three optional fields: `name` for the tool name, `thinking` for an assistant's extended thinking, and `attachments` for artifacts produced or consumed at that turn.